**We're rolling Claude Desktop out to Macs and Windows PCs for Claude for Government. I planned to install the app first and configure it later. Does the order matter, and are there secrets in the config?**

Reverse the order. Push the required values as device policy before the app, so that users land directly on the organization sign-in screen. Those values, listed in the Claude for Government documentation, are the bootstrap address, which points the app at Claude for Government, and the settings that keep it there.

On macOS they go in a configuration profile, and on Windows in machine policy. They carry no secrets. Whenever you change a profile later, fully quit and reopen the app.